Twenty positions is the most that the Claude API examines per cache breakpoint when hunting for a previously written prefix. Position one is the block carrying `cache_control`, which leaves 19 earlier positions to try. After 20 misses the search ends, unless a further explicit breakpoint exists, in which case the search picks up from there. Prompt caching calls this 20-block limit the lookback window.